**Minimum scope for an audit pipeline on the Claude Compliance API?**

*Events only. No chat content, no deletes.*

Select `read:compliance_activities` and nothing else when you create the Compliance Access Key. That scope grants reading the Activity Feed, the Compliance API's record of an organization's activity events, and an audit pipeline that only reads the feed needs no other scope.

How many organizations appear in the feed depends on what the key covers. A key covering the parent organization reads events for the parent and for all of its linked organizations, the workload organizations beneath it. A key for a single organization can access only that organization.